A logistics company lets staff ask Claude about shipments held on a private network, and the engineer who inherited the connection wants to update it without taking dispatchers offline. That connection is an MCP tunnel in Claude Enterprise, and moving it to the current release is called migration. A tunnel needs migrating in two cases: it doesn't run one of the supported releases, or it needs a later one.

No single procedure covers every tunnel. The correct steps depend on what the tunnel runs today, and following the wrong ones can cut it off. Before running any command, the engineer opens claude.ai, goes to **Organization settings > Tunnels** (https://claude.ai/admin-settings/tunnels) and selects the tunnel. What that page displays identifies the starting point and therefore the path to follow.